**If I skip a progress update, do I throw its output away and call the API anyway so Claude can carry on?**

Do the opposite on both counts. When an async tool loop on the Claude Messages API skips a progress update (new output from a tool call that is still running), it keeps that update's output and sends no request. Suppose a test run has printed new lines and your loop decides not to add them to `messages` now. Hold on to those lines and make no API call for them. In Anthropic's sample Python loop, which has no progress updates until you add them, the skip belongs in `add_results`, the function that puts results into `messages`.